**Q: What happens to my plugin when Claude Code starts up?**

The plugin-structure skill in Anthropic's plugin-dev plugin calls this the discovery phase. Its component-patterns reference lists five steps:

1. **Scan enabled plugins.** Claude Code reads `.claude-plugin/plugin.json`, the manifest, for each enabled plugin.
2. **Discover components.** It looks in the default paths and in any custom paths.
3. **Parse definitions.** It reads YAML frontmatter and configurations.
4. **Register components.** The components become available to Claude Code.
5. **Initialize.** Claude Code starts MCP servers and registers hooks.

Discovery is the first of two lifecycle phases in that reference. The second, activation, covers what occurs when a component is used, for example when a user types a slash command.